One client is already configured for a workspace, and now a Claude API call must go out for `wrkspc_other`. The Anthropic C# SDK handles this by copying the client with a different `anthropic-workspace-id` header and calling `Messages.Create` on the copy. The copying method is `WithOptions`.

```csharp
AnthropicClient client = new(new ClientOptions
{
    ExtraHeaders = new Dictionary<string, string> { ["anthropic-workspace-id"] = "wrkspc_..." },
});

var otherWorkspace = client.WithOptions(options => options with
{
    ExtraHeaders = new Dictionary<string, string> { ["anthropic-workspace-id"] = "wrkspc_other" },
});

var reply = await otherWorkspace.Messages.Create(new MessageCreateParams
{
    Model = "claude-opus-5-6",
    MaxTokens = 1024,
    Messages = [new UserMessageParam { Content = "Hi" }],
});
```